# Code review: model settings for a two-path Messages API service

The pull request configures two request paths. These fragments show only the fields under review.

Quick-reply path:

```json
{"model": "claude-opus-4-8", "speed": "fast"}
```

Agent path, previously on Claude Fable 5.1:

```json
{"model": "claude-fable-5-2"}
```

**Comment 1, quick-reply path.** This combination has an end date. Fast mode for Claude Opus 4.8 was deprecated on October 30, 2026, and the request returns an error after removal on November 30, 2026. Please migrate this path to Claude Opus 5.5 to keep fast mode.

**Comment 2, agent path.** The description says that the agent rewrites `system` between turns, and the fragment does not set `prefix_mismatch_behavior`. On Claude Fable 5.2, as on Claude Mythos 5.2, failing the prefix check with that parameter unset yields a 400 error, whichever account sends the request. Audit every place that changes `system`, `tools`, or earlier messages before merging.

**Comment 3, advisor choice.** The description also proposes using the advisor tool with Claude Fable 5.2 as executor and an Opus model as advisor. That returns a 400 error. An executor that is Claude Fable 5.2 or Claude Mythos 5.2 accepts only one of those same two models as its advisor.

**Comment 4, error handling.** The plan is to parse response bodies to tell failures apart. The SDKs gained error codes on November 4, 2026, so parsing is unnecessary. Every API error carries the API's error code, message, and details, and each code has a dedicated exception class, or a constant in Go. Update to the latest SDK version first, since error codes require it.